**On-device features in Apple apps, and how Claude extends them**

Apple's Foundation Models framework lets developers work with models natively from Swift. One of its features is guided generation, through which the framework returns typed Swift values; according to Anthropic's June 8, 2026 announcement, this can take as few as three lines of code. Developers can use the framework to tap Apple's on-device models for tasks that are fast and local, with summarization and extraction as typical cases.

By the time of that announcement, Anthropic said, the framework already powered a range of intelligent on-device features. It named three patterns: journaling apps that surface personalized prompts, document apps that summarize contracts, and learning apps that explain a concept at a student's level. Anthropic's claim was that adding Claude, through its new Swift package for the framework, extends each of those patterns.

Two illustrations showed what the extension looks like. In the first, a journaling app keeps producing daily prompts on the device, and then asks Claude to find threads across months of entries. In the second, a study app defines a term on the device, and hands off to Claude when the student asks "why does this matter for everything else we've covered?" Each illustration leaves the short opening task with Apple's on-device model and gives Claude the request that spans more material.